Every plugin that Omar passes to `--channels` when launching Claude Code is suddenly turned away, including ones his newsroom's IT desk approved last month. He changed nothing on his own laptop.

The likely cause is `allowedChannelPlugins`, an allowlist in Claude Code's managed settings, which his organization deploys to every machine. On Claude Code v2.1.267 or later, an invalid value for this key is enforced as an empty allowlist until it is fixed, so no channel plugin passed to `--channels` is admitted. When only an individual entry is invalid, Claude Code strips that entry and enforces the rest. Versions before v2.1.267 behave differently: they drop the whole key when its value or any entry is invalid.

Omar runs `claude doctor`, which lists each invalid entry with its source and field, and sends the result to the administrator who maintains the policy so the value can be corrected.